A podcast platform's assistant has started several transcription jobs and told Claude that each is still running. Now the jobs finish one by one, and the developer has to deliver the transcripts.

With async tools on the Claude Messages API, a call first answered with `"status": "running"` gets a second `tool_result` with the same `tool_use_id`. On success it carries the output and no `status`. On failure it carries the error text and `"status": "failed"`. In Python, with `running` mapping ids to futures and `episodes` mapping ids to episode names:

```python
futures.wait(running.values(), timeout=seconds, return_when=futures.FIRST_COMPLETED)
results = []
for tool_use_id, future in list(running.items()):
    if future.done():
        del running[tool_use_id]
        episode = episodes.pop(tool_use_id)
        error = future.exception()
        if error is None:
            results.append({"type": "tool_result", "tool_use_id": tool_use_id, "content": future.result()})
        else:
            results.append({"type": "tool_result", "tool_use_id": tool_use_id,
                            "content": f"{episode}: {type(error).__name__}: {error}", "status": "failed"})
```

The wait returns when the first call finishes, and the loop then collects every call that is done.